The `with()` method on `MessageParam` and on `BetaMessageParam` still exists after a PHP project moves to the Claude API SDK release for API version `2026-10-21`. Its return value is now an object of the class that goes with the `role` argument. For the non-beta method, that class is `UserMessageParam`, `AssistantMessageParam`, or `SystemMessageParam`. Code that passes its arguments by name keeps working without edits:

```php
// Returns a UserMessageParam
MessageParam::with(content: 'Hello, Claude', role: 'user');
```

Positional calls are the exception, because the parameter order changed and `role` now comes first.